When score counts for more than the fastest possible finish, one of two speed options held up better for a lone Claude Opus 5.5 agent on the Claude API. Its margins over `low` effort were 11.0 points on Anthropic's physics problems, 9.2 on DRACO research tasks and 2.5 on Humanity's Last Exam, though the typical task ran longer by a factor between 1.2 and 3.2. That option is `medium` effort with the time-matters sentence and elapsed-time clock, a seconds marker added before each request. For the largest cut in time and cost, `low` effort remained ahead, at the greater loss of score.